**Does each linked organization get its own 600 requests per minute on the Compliance API?**

*Our Claude Enterprise tenant has several linked orgs, and I planned one polling job for each.*

No. The limit of 600 requests per minute applies to each parent organization, the tenant's top-level container, and all `/v1/compliance/*` endpoints share it. Your jobs will draw on one budget together. A per-organization limit applies only to a standalone Claude Console organization, meaning one with no parent.

The two kinds of session endpoint differ. Local session endpoints, which return transcripts of sessions on users' machines, count only against the shared limit. Remote session endpoints carry a second request budget on top of it, so a job that fetches remote transcripts has two budgets to respect.